**Where to ask Claude about restricted work**

Some tasks involve information meant for a limited group: a people matter, a finance question, legal work, or a customer escalation with confidential detail. When a team using Claude Tag wants Claude's help with one of these, the request belongs in the private channel that group already uses. The reason is that Claude treats the channel's boundary as its own, so the work stays with the channel's members just as it does when only people are involved.